**`stop_reason.type == "requires_action"` on `session.status_idle`**

`requires_action` is the stop reason meaning that a Claude Managed Agents session is waiting on the client. When a `session.status_idle` event carries it, the event loop must stay on the stream. For any other `stop_reason.type`, the idle event is a point to break. A `session.status_terminated` event is the loop's second exit.

```python
for event in stream:
    if event.type == "session.status_idle":
        if event.stop_reason.type != "requires_action":
            break
    elif event.type == "session.status_terminated":
        break
```

Here `stream` comes from `client.beta.sessions.events.stream` in the Anthropic Python SDK.